**Q: Our backend team already uses Amazon Bedrock's Converse API. Can they reach Claude Sonnet 4.6 through it, and which endpoint is it on?**

Yes, they can. Amazon Bedrock serves Claude Sonnet 4.6 on the `bedrock-runtime` endpoint, which covers both the InvokeModel API and the Converse API, so either one is a route to the model.

The detail to get right is the identifier. On `bedrock-runtime`, Claude Sonnet 4.6 goes by a Bedrock-style model ID:

```
global.anthropic.claude-sonnet-4-6
```

That differs from `claude-sonnet-4-6`, the ID for the same model on the Claude API and on Claude Platform on AWS. If your team copies settings from a project built on the Claude API, have them swap in the Bedrock-style ID.